**Same Claude Code CLI, three ways to sign in: API key, personal subscription, Enterprise. Does zero data retention differ?**

It does. Legacy zero data retention (Legacy ZDR) follows the access method:

- **API keys from a Commercial organization** (one under Anthropic's Commercial Terms of Service): Legacy ZDR applies if that organization has the arrangement. One carve-out remains: with metrics logging enabled in Claude Code, productivity data such as usage statistics is exempt and may be retained.
- **A consumer plan** (Claude Free, Pro, Max, or Ultra): not covered.
- **Claude Enterprise:** not covered by Legacy ZDR. Claude Code on Claude Enterprise has a separate ZDR offering, limited to qualified accounts and enabled separately by Anthropic.